# Change request: confirm retention behavior before a long pause on Kubernetes

**System:** self-hosted Claude Managed Agents on Kubernetes

**Request.** An agent will be paused for several days while its tools are reviewed. Pausing interrupts its running sessions and blocks new work. The team wants the sessions' `/workspace` volumes to survive the pause and the unpause.

**Risk.** A pause is not a guarantee that idle time stops accumulating. On Kubernetes, retention is governed by `dispatcher.retentionDays`; the Docker Compose counterpart is `CMA_SANDBOX_WORKSPACE_KEEP` in `.env`, which doesn't apply to this cluster.

**Items to verify**

1. **Value of the setting.** The dispatcher records a pause only while `dispatcher.retentionDays` is above `0`.
2. **Whether the pause gets recorded.** The dispatcher's check runs at 5-minute intervals. If it never recorded the pause, the retention days don't restart from zero.
3. **Release.** This cluster is behind the latest release. Anyone in that position should find out whether `dispatcher.retentionDays` can delete files while a pause is in effect.

**Unpause plan.** A session that is already beyond its idle limit can lose `/workspace` shortly after the agent is unpaused, so the order of the steps is fixed:

1. Confirm that the agent's `status.type` is `paused`, not `pausing`.
2. As an administrator, send every idle or `paused` session an update session request that changes nothing. This resets its idle time.
3. Send the unpause request right afterward. It is a `POST` to `/v1/agents/<agent-id>/unpause`, made over HTTP because the SDK and the `ant` CLI have no method for pausing an agent.